GitHub Actions runs the end-to-end tests of the Claude Agent SDK for Python automatically whenever there is a push to the `main` branch of anthropics/claude-agent-sdk-python. The tests also run on manual workflow dispatch. Because they call the actual Claude API and need an Anthropic API key, the workflow takes `ANTHROPIC_API_KEY` from GitHub Secrets.